# From requirement to AWS service: a lookup for Claude Managed Agents on Amazon Bedrock

Claude Managed Agents on Amazon Bedrock is a beta service operated and billed by AWS, and several common requirements are met by other AWS services. Guides written for Claude Managed Agents generally describe the Claude API, so compare them with the Bedrock differences before relying on them.

**"The agent's built-in tools need somewhere to run."** Those tools, called the agent toolset, run in a sandbox that is picked session by session. One choice is your own AWS account, where Amazon Bedrock AgentCore Runtime executes the tools and assigns a separate container to each session. The other choice is your own machine.

**"The agent needs MCP tools, or has to search the web."** Amazon Bedrock AgentCore Gateway provides MCP tools to agents, and AWS's Web Search Tool is one of them. AWS describes it on its "Add tools and skills" page. Two controls govern access: the IAM role of the session and the authorization of the gateway itself.

**"A session should begin at set times."** Amazon EventBridge Scheduler can launch sessions on a schedule.

**"The account isn't prepared yet."** AWS's guide to Claude Managed Agents contains the integration details. Work through it first to set up the AWS account, the IAM roles and the sandbox.

**"The project won't use an SDK."** The same AWS guide links to a REST API reference for calling the service directly.